**Worked example: how long will an environment cleanup take?**

An operations engineer wants to archive 150 unused environments in Claude Managed Agents (beta) with a Python script, and needs a time estimate.

*Collecting the candidates.* The Python SDK fetches later pages automatically when the list result is iterated, following the `next_page` cursor forward to the end:

```python
candidates = [e for e in client.beta.environments.list() if is_unused(e)]
```

Here `is_unused` is the engineer's own function. The same direct iteration works in TypeScript. In any other SDK language, looping over the plain list result would examine one page and miss the rest, so the separate auto-paginating method is required.

*Finding the limit.* Environments have a dedicated rate limit group. All operations share 60 requests per minute per organization, and no more than 5 may be concurrent. The groups for Agents, Sessions and Vaults list no such concurrency maximum, so a worker pool of 20 copied from a session script is too wide for this job. Five workers is the ceiling.

*The arithmetic.* Archiving takes 150 calls to `client.beta.environments.archive`. At 60 per minute that is about two and a half minutes. The page fetches from the listing are environment operations too, as is any environment traffic from elsewhere in the organization, so the real run is somewhat longer.

*If the script goes too fast.* The API responds with `429` and `rate_limit_error`, plus a `retry-after` header giving the number of seconds to hold off. The Anthropic SDK honors that header and retries automatically. Pacing the calls at about one per second across all workers keeps the script near the limit without depending on retries.